With `"omitted"` chosen as the thinking `display` value, a streamed Claude API response skips the thinking text that would otherwise arrive before the answer. Thinking is the work Claude does ahead of replying. Because no thinking text is sent first, the answer can start sooner in the stream. The price stays the same, as the full thinking is billed with `"omitted"` just as with any other `display` value.